**First time doing this. What ID do I need for Claude's Cyber Verification Program? I have a photocopy of my passport handy.**

A photocopy won't be accepted. To verify as an individual for the Cyber Verification Program (CVP), have two things ready:

- A valid government-issued photo ID, as the physical document: a passport, driver's license, state/provincial ID card, or national identity card.
- A phone with a camera, since you may be asked to take a live selfie with it.

Verifying on behalf of an organization takes those same items plus identifying information about the organization: its legal name, address, and business registration number.